**Where Claude Opus 4.5 takes a reasoning budget, and where it doesn't**

*I'm filling in a compatibility sheet. For Opus 4.5 with a manual thinking budget, which rows get a check mark?*

Mark these six as available for extended thinking (`thinking.type: "enabled"` with `budget_tokens`), all through the Messages API:

* Claude API
* Amazon Bedrock (bedrock-runtime)
* Claude Platform on AWS
* Claude Models on Google Cloud (Anthropic managed)
* Claude Models on Google Cloud (Google managed)
* Microsoft Foundry (hosted on Anthropic)

Leave two rows blank. Amazon Bedrock (the variant that isn't bedrock-runtime) and Microsoft Foundry hosted on Azure don't list Claude Opus 4.5 for the feature; both list only Claude Haiku 4.5. A footnote is worth adding too: extended thinking is a legacy feature, with adaptive thinking as its recommended alternative.